A cutover is how a team with an existing Anthropic organization adopts Claude Models on Google Cloud (Anthropic managed): it creates a new organization and then shifts workloads over. Converting the old organization isn't possible, even when it is used with the Claude API directly. Since neither organization depends on the other, both can serve traffic in parallel, and workloads can move gradually on the team's own schedule. Billing for the old organization continues as it is today.